Three people at a logistics startup want vulnerability checks in different places. Ines works interactively with Claude Code, Tom prefers typing commands in his shell, and their engineering manager wants pull requests checked on GitHub. The manager also asks whose account pays.

The Claude Security plugin for Claude Code covers all three:

- **In a session:** Ines scans and fixes the codebase with whichever models she has access to in Claude Code.
- **From the shell:** Tom uses the `claude-security` command.
- **In GitHub Actions:** the manager adds the plugin's job to scan pull requests.

Usage is attributed by where the scan runs. A scan in a session or shell counts toward the usage of the person running it, so Ines and Tom each use their own. A GitHub Actions scan counts toward the account that owns the job's model credential.